**Interleaved thinking comes with adaptive thinking**

Interleaved thinking is thinking that happens between tool calls. On the Claude API, adaptive thinking (`thinking.type` of `"adaptive"`) includes it with no beta, so thinking between tool calls is always possible in that mode. Extended thinking handled it differently: a beta was required, and only certain models supported it. A request that migrates to adaptive thinking should have `interleaved-thinking-2025-05-14` deleted from its betas.